Ask a generative AI model with no tools about an event that took place after its training data ends, and it has nothing to draw on. Training data is its entire supply of knowledge, and that supply stops growing on a fixed date. Tools are the exception, since they can bring in later information. The fixed date is called the knowledge cutoff, a term explained in the Knowledge lesson of the AI Capabilities and Limitations course at Claude Academy.